Hana has several months before the bar and cannot decide how long to spend learning material before switching to practice and final review.

The study-plan skill of the Law Student plugin, part of Anthropic's claude-for-legal repository, answers with fixed proportions in normal mode, which it uses when the exam is 4 or more weeks away. It splits the available weeks into three phases. Learning takes the first ~60% of the time, drilling takes the next ~30%, and review takes the last ~10%. The skill's example plan, for an exam on 2026-07-28, dates them like this:

```yaml
phases:
  - name: learning
    start: 2026-05-08
    end: 2026-06-20
    focus: outlining, flashcards, introductory MBE
  - name: drilling
    start: 2026-06-21
    end: 2026-07-18
    focus: MBE volume, essay practice, simulated conditions
  - name: review
    start: 2026-07-19
    end: 2026-07-27
    focus: weak-subtopic review, full practice exams
```

Hana's own dates would follow from her exam date.